**The primary thread's stream carries run events**

The session's event stream in Claude Managed Agents (beta) is the primary thread's stream, and it delivers the `workflow_run.*` events of each workflow run, an execution of the agent's multi-agent program. Listing the session's events returns them too. Webhooks do not fire for them. Status events from the run's threads arrive on that same stream, each naming its thread in `session_thread_id`, spelled `sessionThreadId` in Java, `sessionThreadID` in PHP, and `SessionThreadID` in C# and Go.